**Keeping a model's answers tied to the document**

When a model returns claims that its input document never made, three basic measures come first: permit an "I don't know" response, require a quote ahead of the answer, and require citations back to the text. Two further measures complete the standard set, namely a verification pass in a second request and a restriction on outside knowledge. These five techniques make the problem rarer. Claude Academy's Introduction to Evals course calls the problem an unsupported answer, or hallucination.